**When accuracy alone says too little**

One accuracy figure counts correct answers without showing what kind of mistake produced the wrong ones. Take a Claude-powered app that flags urgent support tickets, evaluated on inputs where some tickets are urgent (positives) and others are not (negatives). Missing an urgent ticket and flagging a routine one are different errors, yet both lower accuracy identically. An eval set that holds positives and negatives therefore calls for measures that separate those errors: the confusion-matrix metrics of precision, recall and specificity.